# Briefing: the check-in that closes step 4 of the single-agent-loop-kit skill

**Context.** Anthropic's single-agent-loop-kit measures each change to a multi-agent system on the same eval before and after. Step 4 of its skill turns a subagent into a tool that the main agent calls. The comparison then lands in one of four outcomes: holds, unclear, worse, or still worse after a fix. Claude's job under the skill is to recommend at a check-in, and the choice belongs to the person.

**Layout.** The check-in follows the format in `SKILL.md` and has three parts.

**Found** presents the evidence:
- the comparison table
- every task that changed, with its cause from the trace
- anything that was skipped
- any task whose route changed
- what was edited in the main agent's prompt

**Recommend** names keep, fix or revert, or more reps (further repeated runs) when the result is unclear, and gives the reason. It also names the next item on the worklist along with that item's token estimate from the baseline. The estimate comes from `estimate.py` and is shown next to what this run used.

**Need** is a single question, with the next worklist item filled in:

> "Keep it and go on to <next item>? keep and go on / keep and stop / fix / revert"

**Afterward.** Once the person has answered, the item is ticked in `PLAN.md`, and the entry records both the numbers and the decision the person made.